`match.claims.sub` holds a Google service account's numeric unique ID in an Anthropic federation rule for Workload Identity Federation. Google never reuses this ID, whereas an account can be deleted and a new one created later under the same email. Set `sub` beside `email` so both must match before the workload gets Claude API access. Use the full ID, and never use `subject_prefix` for Google tokens.

```json
"claims": {
  "sub": "104892101234567890123",
  "email": "inference-worker@my-project.iam.gserviceaccount.com"
}
```